Every morning a data analyst opens one terminal to start her tool server and a second one for the chatbot that uses it. The Python SDK for the Model Context Protocol (MCP), version 2.4.0 or higher, removes the first step. When `Client` is given `StdioServerParameters`, which describes the command that starts the server, it launches that command itself. In the client tutorial (docs version 2026-07-28), `server_command` is a list holding the command and its arguments:

```python
server_params = StdioServerParameters(command=server_command[0], args=server_command[1:])

self.client = await self.exit_stack.enter_async_context(
    Client(
        server_params,
        mode="auto",
        client_info=Implementation(name="mcp-client-python", version="1.0.0"),
    )
)
```

Here `self.exit_stack` is an `AsyncExitStack`, which keeps the connection open after the connecting method returns. The server runs as a subprocess, and the client talks to it over stdio.